**HTTP 409 from a vault**

Status 409 is the duplicate-key response of a vault, the credential store in Claude Managed Agents (beta). Every credential has a key that depends on its type: `mcp_server_url` for an MCP credential and `secret_name` for an environment-variable credential. The key has to be unique among the active credentials in that vault. Receiving a 409 while adding a credential therefore tells you that an active credential in the same vault already holds that value.